# Worked example: a participant gallery that follows the window size

This exercise applies the Custom UI example for the Zoom Meeting SDK on Windows, from the partner-built Zoom plugin in anthropics/knowledge-work-plugins. The SDK renders video into a container inside the app's window, and the gallery is a strip of "normal" video elements, one per participant.

**Includes.** Among the example's headers, order matters for these two, with audio ahead of participants:

```cpp
#include <meeting_service_components/meeting_audio_interface.h>
#include <meeting_service_components/meeting_participants_ctrl_interface.h>
```

**Binding a tile.** Every normal element needs a participant. The example cautions that an element with no subscription shows nothing.

```cpp
pNormal->Subscribe(userId);
pNormal->SetResolution(VideoRenderResolution_360p);
pNormal->Show();
```

**Laying out after a resize.** Suppose that the client area becomes 1200 wide and 1000 high, with four gallery tiles. The layout code first resizes the container. According to the example, skipping `Resize()` when the window changes size leaves the D3D surface mismatched with the window.

```cpp
pVideoContainer->Resize(clientRect);

int activeHeight = (int)(totalHeight * 0.7);
int elemWidth = totalWidth / (int)galleryElements.size();
for (int i = 0; i < galleryElements.size(); i++) {
    RECT r = { i * elemWidth, activeHeight, (i+1) * elemWidth, totalHeight };
    galleryElements[i]->SetPos(r);
}
```

With these numbers, `activeHeight` is 700, which reserves the top 70% for the active speaker, and `elemWidth` is 300. The third tile, where `i` is 2, receives the rectangle `{ 600, 700, 900, 1000 }`. Those values are positions within the video container, because `SetPos()` takes coordinates relative to the container and not to the screen or the parent window.